**Q: In Go I wrote `client := bedrock.NewMantleClient(...)` to reach Claude in Amazon Bedrock, assuming it hands back just a client. Wrong?**

Yes, it returns two values, a client and an error. The function comes from `go get github.com/anthropics/anthropic-sdk-go/v2/bedrock`, takes a context plus a `bedrock.MantleClientConfig`, and targets the `bedrock-mantle` endpoint.

```go
import (
	"context"
	"fmt"

	"github.com/anthropics/anthropic-sdk-go/v2"
	"github.com/anthropics/anthropic-sdk-go/v2/bedrock"
)

func main() {
	client, err := bedrock.NewMantleClient(
		context.Background(),
		bedrock.MantleClientConfig{AWSRegion: "us-east-1"},
	)
	if err != nil {
		panic(err)
	}

	message, err := client.Messages.New(context.Background(), anthropic.MessageNewParams{
		Model:     "anthropic.claude-opus-5-5",
		MaxTokens: 1024,
		Messages: []anthropic.MessageParam{
			anthropic.NewUserMessage(anthropic.NewTextBlock("What is a goroutine?")),
		},
	})
	if err != nil {
		panic(err)
	}

	for _, block := range message.Content {
		if textBlock, ok := block.AsAny().(anthropic.TextBlock); ok {
			fmt.Println(textBlock.Text)
			break
		}
	}
}
```

Messages go out through `client.Messages.New`, which returns an error too. The type assertion `block.AsAny().(anthropic.TextBlock)` picks out text blocks.